**Q: Is there a way to run Twitter ads from inside Claude?**

Yes. The Claude marketplace lists a plugin called X Ads by Markifact, which lets you create, manage and report on X Ads in Claude. X Ads and Twitter Ads are the same thing here: the listing calls the underlying connector Markifact's "X Ads (Twitter Ads) MCP". MCP stands for Model Context Protocol, a standard for connecting Claude to outside tools. The plugin therefore covers three kinds of work: setting up new advertising, adjusting what already exists, and pulling reports. Markifact's listing adds one condition that applies to any edit: "Every change waits for your approval."